**Changing behavior mid-chat without losing the cache**

*If rewriting `system` or changing effort can reset prompt caching on the Claude API, am I stuck with my opening configuration for the whole conversation?*

You aren't. The Claude API has append-only forms, which add to the end of the conversation and leave what was already sent untouched. To give new instructions, send a mid-conversation system message in place of rewriting `system`. To change effort, use per-message effort in place of a top-level effort change. Both stand in for changes that can restart the prompt cache and lengthen the wait for the first token. Check the current documentation for availability and parameters of each before you build on them.